A tool under Claude Code's Bash sandbox sometimes needs nothing more than permission to write to one location, such as `~/.kube`. Removing it from the sandbox through `sandbox.excludedCommands` can hand it your own access to files, credentials, and hosts. The narrower option adds the path it needs and leaves the tool isolated. That option is `sandbox.filesystem.allowWrite`:

```json
{ "sandbox": { "enabled": true, "filesystem": { "allowWrite": ["~/.kube"] } } }
```